Claude for Manufacturing is a plugin in Anthropic's claude-plugins-official GitHub repository. Its skills cover work a plant runs on, including quoting make-to-order jobs, writing nonconformances and 8Ds, diagnosing breakdowns and reporting the morning numbers. Its README labels it a reference implementation: it is not actively maintained or monitored, and it is provided AS IS, without warranty.